A QA lead at a company that builds a Model Context Protocol (MCP) client would like to try upcoming protocol changes against her product before they are official. So far her team has waited for release day and tested in a hurry afterward.

The SDK beta milestone gives her an earlier start. Under SEP-3398, the MCP process proposal accepted on 2026-10-14, betas of the Tier 1 SDKs are published for ecosystem testing 1.5 months before a specification release. Tier 1 is the level in MCP's SDK tiering policy that is expected to support a specification before its release. SDK implementation of a proposal begins after the proposal is accepted, so that work follows the acceptance decision. She can schedule testing to start at the beta milestone and take the exact date from the published release calendar.